# How to Audit a Repository Before Changing Its Claude Model

Before pointing a Claude API codebase at a current Claude model, inspect three places: the request builder, the conversation store and the prompt files.

**Pass 1: the request builder.** Compare what it sends with the version of the target model.

- For Claude 4.6 or later, plan to replace extended thinking with adaptive thinking, and set thinking depth through effort.
- For Claude 4.6 or later, or Claude Mythos Preview, find any code that writes text into the last assistant turn. Such prefilled responses are no longer supported there.
- For Claude 4.7 or later, search for `budget_tokens`, plus `budgetTokens` in Java or PHP files and `BudgetTokens` in C# or Go files. Those models return a 400 error for it.

**Pass 2: the conversation store.** Trace an assistant turn from the API response to the next request. It should arrive exactly as the API returned it, with thinking blocks (the parts holding Claude's thinking) untouched. Confirm that the history only grows by appending.

**Pass 3: the prompt files.** Mark each prompt with additions and deletions, since migration calls for both.

- Add a precise description of the output you want to see.
- Add explicit feature requests. If a prompt generates a web interface and the product needs animations or interactive elements, the prompt should name them.
- Trim anti-laziness lines, meaning text that urged earlier models to be more thorough or to use tools more aggressively. Claude 4.6 models are more proactive and might overtrigger on them.

Record each finding with its file and the model version that makes it relevant, so the fixes can be assigned before the switch.